**Q: Several times a day I tell Claude Code "shorter, please." Is there a way to set that once instead of nagging?**

Set an output style. In Claude Code, an output style is a set of instructions that defines Claude's role, tone, and response format for every response in a session. The built-in Concise style gives shorter responses, which matches your request. Output styles are also the right choice when you keep asking Claude to explain more or to answer in the same format, or when you want Claude working as something other than a software engineer. Custom styles are possible too, such as one that answers every question with a diagram first.